To build an admin dashboard for a university lab, Oluwaseun needs type definitions for an organization settings response from the Claude API. He has been guessing the shape from a single saved reply and can't tell which fields are always there.

The beta Get Compliance Settings endpoint, `GET /v1/organizations/compliance_settings`, returns a `BetaComplianceSettings` object with three fields. `type` is always `"compliance_settings"`. `state` is a `BetaComplianceSettingsState` that tells whether the Compliance API is enabled, and it takes one of two forms: `BetaComplianceSettingsStateEnabled`, whose `type` is `"enabled"`, or `BetaComplianceSettingsStateDisabled`, whose `type` is `"disabled"`.

The third field, `access_transparency`, is a `BetaAccessTransparency` object and should be marked optional in his types. The API returns it only when the request sends `anthropic-beta: efs-2026-10-01` and Access Transparency is available to the organization.